**Reading the policy that is really on the key**

An old wiki page holds what the team behind a translation plug-in believes is their AWS key's policy. Attaching the key to a workspace on Claude Platform on AWS fails, and nobody is sure the wiki copy matches what was deployed.

When troubleshooting customer-managed encryption keys (CMEK) on AWS KMS, the key policy can be printed directly with the AWS CLI:

```bash
aws kms get-key-policy \
  --region <REGION> \
  --key-id <KEY_ARN> \
  --policy-name default
```

The placeholders are the key's region and its ARN, and the policy name is `default`.

On Claude Platform on AWS, the next step is to compare this output with the policy shown on the setup page; a difference points to a key policy mismatch, one cause of a failed attach. The same command also helps when CMEK verification of an AWS KMS key fails.